Halfway through an overnight job, Priya's multi-step run in Claude Code, Anthropic's agentic coding tool for the terminal, fails. Several of its agents had already finished, and she doesn't want to wait for them a second time. Claude Code 2.1.345 added a way to resume workflows that failed or that the user stopped. She opens `/workflows` and presses `p`. Agents that had finished don't run again.

Later she wants to select a passage of output while in fullscreen mode, and dragging on her trackpad keeps slipping. The same release added Shift-click selection, which needs no dragging: she clicks the start of the text, then Shift-clicks the end. This works only in terminals that pass Shift-clicks to Claude Code, so whether she can use it depends on her terminal.